Technical discussion and proposal review for Model Context Protocol (MCP) interceptors, the planned validators and mutators for agent context, take place in a recurring meeting. Each one runs for 60 minutes on a biweekly schedule. In the charter dated 2026-04-21, this meeting is listed as the Working Session of the MCP Interceptors Working Group.